Weekly limits on a Claude account renew on a usual day and at a usual time, and that timing holds even when usage is restored partway through the week. A person who refills their weekly usage limit early still sees the regular renewal arrive on schedule. The early refill comes from a limit reset, an offer given occasionally to eligible plans, and it doesn't shift the weekly schedule.